**What comes back after I create a service account? I need to store its ID.**

The Claude API's beta endpoint `POST /v1/organizations/service_accounts` returns a `BetaServiceAccount` object, and the identifier is in `id`. The example 200 response also shows the type, name, description, role, and timestamps with actor IDs for creation, update and archiving:

```json
{
  "id": "svac_01SDCCSbTxrXDpWc1phhtcfK",
  "archived_at": "2019-12-27T18:11:19.117Z",
  "archived_by_actor_id": "archived_by_actor_id",
  "created_at": "2024-10-30T23:58:27.427722Z",
  "created_by_actor_id": "created_by_actor_id",
  "description": "description",
  "name": "ci-deploy-bot",
  "organization_role": "admin",
  "type": "service_account",
  "updated_at": "2024-10-30T23:58:27.427722Z",
  "updated_by_actor_id": "updated_by_actor_id"
}
```

The `admin` role shown there is an example value; a request that omits `organization_role` defaults to `developer`.